Keeping a Java project on SDK 2.x holds it before API version `2026-10-21`, which Claude models numbered 4.6 or lower do not support on Amazon Bedrock (`bedrock-runtime`). Gradle users express the limit as `2.+`. Anyone running Anthropic's example that lists models adds AWS's client, `software.amazon.awssdk:bedrock`. In Maven, the two limited artifacts are `anthropic-java` and `anthropic-java-bedrock`:

```xml
<dependency>
    <groupId>com.anthropic</groupId>
    <artifactId>anthropic-java</artifactId>
    <version>[2.0.0,3.0.0)</version>
</dependency>
<dependency>
    <groupId>com.anthropic</groupId>
    <artifactId>anthropic-java-bedrock</artifactId>
    <version>[2.0.0,3.0.0)</version>
</dependency>
```